**Organization-wide toggle and role grant in Claude Enterprise**

The organization-wide toggle and the role grant are the two layers that control whether a group can use a surface in Claude Enterprise. A surface is a place where members use Claude, such as Claude Cowork or Claude Code. Both layers must allow it. The toggle is an on/off switch that each surface has for the whole organization, and it acts as the ceiling: with it off, nobody has that surface, whatever their role allows. The role grant decides who has access beneath that ceiling.